**Q: People keep hesitating over the prompts in my Claude Code slash command. How should I word questions for AskUserQuestion?**

The command-development skill in Anthropic's plugin-dev plugin gives five rules for writing questions for AskUserQuestion, the tool that asks users multiple-choice questions during a command. Be specific: ask "Which database?" rather than "Choose option?". Describe pros and cons in the option descriptions so that trade-offs are visible. Give enough context that the question text stands alone. Guide the decision by helping the user make an informed choice. Finally, stay concise, with a header (the question's short label) of at most 12 characters and descriptions of 1-2 sentences.